While testing a notes client with two accounts, Yuki switches to the second login and sees the first account's notes. Her home-made cache stores replies by resource address alone.

The server's replies follow the Model Context Protocol (MCP), version 2026-07-28, and each `ReadResourceResult` (the result of a `resources/read` request) arrived with `"cacheScope": "private"`. The `cacheScope` field gives the intended scope of a cached response. A `"private"` response MAY be cached and reused only within the same authorization context, and caches MUST NOT be shared across authorization contexts. A different access token, for example, requires a different cache.

Yuki's client broke that rule by serving one token's result to another. She can still cache these results, because `"private"` does not forbid it. She gives each access token a separate cache, so the second account never reads entries stored for the first.